A newsroom has an internal calendar listing the recurring digest jobs it runs on Claude Managed Agents. Editors update the calendar by hand, and it drifts whenever someone changes a time or retires an agent.

Those jobs are scheduled deployments, and webhooks can keep the calendar synchronized. Alongside `deployment.paused`, they emit:

- `deployment.created` when a scheduled deployment is created
- `deployment.updated` when properties change, for example an edited schedule
- `deployment.unpaused` when the schedule resumes
- `deployment.archived` on direct archival, or as a result of agent archival or deletion
- `deployment.deleted` on permanent deletion

The archived event handles the retired-agent case, since it fires even though nobody touched the deployment itself. Subscribe to each type in Console under Manage -> Webhooks. Fetch the deployment on receipt to refresh the calendar, except for `deployment.deleted`, where nothing remains to fetch.